**Q: We self-host Jira and Confluence on Atlassian Data Center. I figured the Jira & Confluence option in Claude Tag would take our server's hostname like any other. Will it?**

No, the **Jira & Confluence** entry doesn't cover Atlassian Data Center. Data Center authenticates with a personal access token sent as a Bearer header, which is why it needs a different setup.

Add your instance to Claude Tag as a custom connector instead. Choose the **Bearer** credential type, and enter your instance's hostname under **Allowed websites**.

There's also a network condition. In an Anthropic-hosted environment, the Data Center instance must be reachable from the public internet, so confirm that before you set up the connector.